Before approving the move of Claude Desktop from a cloud provider to Claude Enterprise, an engineering director asks his administrator, Sven, a blunt question: is there anything we control today that we simply lose?

Sven's answer is yes. Most cloud provider settings stop applying in Claude Enterprise, and three of them have no replacement there: telemetry opt-outs, the egress list that limits where Code sessions can connect, and managed MCP servers that run locally on the computer.

The retention of tasks is a fourth gap for most organizations. It has a replacement only when the organization has the HIPAA configuration applied. In that case `cleanupPeriodDays`, the Claude Code managed setting for session retention, also applies to tasks. Migrated chats are included, since chats appear as tasks after the migration.